`message.stop_reason == "tool_use"` is the test that the Claude Cookbook Wolfram Alpha recipe (Anthropic Python SDK, April 3, 2024) applies to learn whether Claude has requested a tool. When it holds, the code picks the first content block of type `"tool_use"`. From that block it reads `name` (which tool), `input` (the arguments) and `id`, which is needed later to label the tool result.

```python
if message.stop_reason == "tool_use":
    tool_use = next(block for block in message.content if block.type == "tool_use")
    tool_name = tool_use.name
    tool_input = tool_use.input
    # tool_use.id is sent back later as "tool_use_id"
```